# Reference: adding a connector from Claude Code on Team and Enterprise plans

On claude.ai Team and Enterprise plans, responsibility for connectors (remote MCP servers attached to claude.ai) is divided: an Owner can add them for the organization, and members connect them. Members can start from Claude Code with `claude mcp add --web <name> <url>`, which on these plans requires v2.1.332 or later and a claude.ai login. (Pro, Max, and Ultra plans need only v2.1.330.)

Claude Code compares the address with the organization's connectors and with the connector directory. Three outcomes are possible.

**1. The organization already added a connector at this address.** Sign in on the page that opens, or connect it at claude.ai/customize/connectors. Then let the command finish and load the tools.

**2. The address is a verified directory listing that the organization hasn't added.** claude.ai shows either a **Request** button or a note saying who can add it.
- With permission to add connectors, add and connect it from the listing.
- Without that permission, click **Request** or ask an Owner. If the command is still waiting, press Enter, and it ends with `claude.ai doesn't list`. Run it again after the organization has added the connector.

**3. Any other address, or the message `Claude Code couldn't check this address`.** The command stops. Check claude.ai/customize/connectors:
- If the connector is there, connect it, then run `/reload-plugins` in an open session or start a new one.
- If it isn't, ask an Owner to add it under **Organization settings > Connectors** on claude.ai (claude.ai/admin-settings/connectors), or add it there yourself if you can. Then rerun the command.